**Q: We're migrating from the single computer tool to `computer_toolset_20260801` on the beta Messages API. Can I copy `display_number` and `enable_zoom` across to the new entry?**

No. Both `display_number` and `enable_zoom` are options of the single computer tool (the `computer_20251124` version accepts the two of them), and neither one is a field of a toolset entry. In Claude's beta Messages API (`POST /v1/messages`), a `computer_toolset_20260801` entry carries exactly three fields:

- `type`, set to `"computer_toolset_20260801"`
- `configs`, optional overrides keyed by member name
- `cache_control`, also optional

Remove those two options when you migrate. The zoom setting has a new home in the toolset at `configs.zoom.enabled`, and zoom is enabled by default there.